To keep a custodian's balances and holdings from appearing next to a portfolio platform's in one client review prep doc, overlapping figures are drawn from a single system. The custodian's fields are sorted into two groups, shared and custodian-only, and the advisor answers one question about which system supplies the shared group. The chosen system is called the book of record in `/pre-meeting`, a skill in Anthropic's Claude for Financial Advisors plugin.